**Reviewing a teammate's browser executor: URLs get cleaned, titles go through with their quotes untouched. Looks inconsistent to me. Flag it?**

Leave the asymmetry alone, because it matches how the API renders the `browser_state` block, the tab report used by the Claude API's browser use tool (`browser_toolset_20260801`). A tab's `url` is rendered verbatim, so your code has to sanitize it before adding it to `tabs`. A tab's `title` gets its double quotes and backslashes escaped by the API at render time. If your teammate escaped them too, Claude would receive the title double-escaped. What you can reasonably request is truncating or dropping suspicious titles, since they're still page-supplied text that Claude reads and can carry a prompt injection.